**Q: New to all this. People tell me to "install the skill" before asking my coding agent for an MCP App. Is a skill some kind of retrained model?**

It's a folder of files. Skills are folders of instructions and resources that an AI coding agent loads when they are relevant to the request. Their job is to teach the agent how to perform a specialized task, and creating MCP Apps (interactive UI applications for the Model Context Protocol) is one such task.

The skill people mean is called `create-mcp-app`. Once it's installed in an agent with Skills support, such as Claude Code, asking for an MCP App leads the agent to recognize the skill as relevant and load its instructions.